**Q: Our agency laptops go through a web proxy we run. How do I make the Claude Code command-line tool use it for Claude for Government?**

Add the proxy variables to the `env` block of Claude Code's managed settings, the administrator-enforced settings that connect each device to Claude for Government (where Claude Code is in early access). `HTTPS_PROXY` and `HTTP_PROXY` hold the proxy's address. `NO_PROXY` holds your bypass list, which keeps `localhost`, `127.0.0.1`, and `::1`. Set every variable twice, under its uppercase and its lowercase name, next to the variables already required in that block:

```json
"HTTPS_PROXY": "http://proxy.example.corp:8080",
"https_proxy": "http://proxy.example.corp:8080",
"HTTP_PROXY": "http://proxy.example.corp:8080",
"http_proxy": "http://proxy.example.corp:8080",
"NO_PROXY": "<your bypass list>",
"no_proxy": "<your bypass list>"
```

Claude Code then uses that proxy wherever the device connects from, and it replaces any other proxy setting on the device.